**Q: I'm new to the Claude for Manufacturing plugin. Does it say anything about preparing an 8D for a customer, or do I just forward the internal report?**

You don't forward the internal report. The plugin, published in Anthropic's anthropics/claude-plugins-official GitHub repository, has a skill called root-cause-capa, and that skill carries a reference file named `redaction.md`. The file covers how an internal 8D, the report of a problem's root cause and corrective actions, becomes a customer-facing pack. It starts from the position that the internal 8D and the version sent to a customer are different documents. Whatever separates them has to be "visible and approved" and is never applied quietly, so every removal is shown to a person who signs off on it.